**Q: Does brand-voice-enforcement ever hand work off to other agents?**

It does, in two cases. The skill, part of Tribe AI's Brand Voice plugin for Claude Cowork, delegates complex or long-form content to the content-generation agent, which is defined in `agents/content-generation.md`. For high-stakes content, it delegates to the quality-assurance agent, defined in `agents/quality-assurance.md`, for validation. The two triggers differ: complexity or length sends the writing to the content-generation agent, and high stakes brings in the quality-assurance agent to check the content.